One session in Claude Managed Agents can start running, stop for input, recover from a transient error through an automatic retry, and finally end by being archived or by an unrecoverable error. The beta webhooks for those moments are, in order, `session.status_run_started`, `session.status_idled`, `session.status_rescheduled` and `session.status_terminated`, and the first repeats each time the status becomes `running`. Code that also reads the event stream has to match other names there: `session.status_idle` for waiting and `session.status_running` for running.